**Briefing: identities and plain-text state in the Anthropic Terraform provider examples**

*Scope.* The Anthropic Terraform provider (public beta, repository `anthropics/terraform-provider-anthropic`) includes four examples that deal with who acts on Anthropic resources. Three concern automation that acts as a service account, and one concerns a configuration that spans several identities.

*Service accounts for automation.* The organization example `federated-ci` creates a workspace together with a service account that GitHub Actions workflows can act as. Teams on GitLab have `federated-ci-gitlab`, which builds the same pair for GitLab pipelines. A third variant, `federated-ci-hcp-terraform`, covers HCP Terraform runs on a self-hosted agent. Whoever applies any of the three needs an `org:admin` profile.

*Several identities in one configuration.* Among the Claude Managed Agents examples, `multiple-identities` creates resources under three identities. Its technique is aliased provider blocks: the configuration holds more than one provider block, each distinguished by an alias.

*Warning on stored files.* According to the examples README, "State and saved plans contain your configuration in plain text." State is the record Terraform keeps of the resources it manages, and a saved plan is a stored list of pending changes. The README refers readers to "Keep state and plans safe" for guidance.

*Provider source.* The repository's main README states that `anthropics/anthropic` is the only official source address. A provider runs with access to the user's Anthropic credentials, and one installed from any other address could read them.